A trainee solicitor in London is told to help with a witness's written evidence for a trial in the Business & Property Courts and isn't sure what the document has to look like. The brief-section-drafter skill in the litigation-legal plugin of Anthropic's claude-for-legal repository sets out the requirements. According to the skill, PD 57AC applies when the jurisdiction includes England & Wales and the request is for a trial witness statement for the Business & Property Courts, or for any CPR-governed proceeding. The statement must be in the witness's own words and must not contain argument. It must identify the documents the witness used to refresh their memory. It must also carry the required confirmation of compliance and the legal representative's certificate. The trainee can take those four points to the supervising solicitor.